Turning off Claude Code's PR Steward, removing a repository, or removing an author can end its watch on a GitHub pull request. Those changes are made by an Owner or Claude Ship admin, and someone in one of those roles has to reverse them first. The restart follows with a `@claude steward` comment or the `claude-pr-steward-watching` label. PR Steward reports this cause with the words `your organization's PR Steward settings no longer cover it`.